Before an Android app initializes the Zoom Video SDK or joins a session, it needs a token, and it gets that token by making a request to its backend with the app's auth context. SDK initialization and the session join both come later in the order. Putting the token request first is the guidance of the Android Lifecycle Workflow page in the Zoom plugin, a Claude plugin for planning, building and debugging Zoom integrations that is found in Anthropic's knowledge-work-plugins GitHub repository.